**Passages from a third-party search service, ready before the call**

A travel site sends a visitor's query to an external search service and gets back several articles. Those articles exist before the model is involved, just like results pre-fetched from an in-house index, results saved from a previous query, or hand-written samples used while testing and developing. All four cases fit the same Claude Messages API technique: wrap each passage in a `search_result` block and include it as top-level content in the user message. Agents built on Managed Agents have to return such blocks from a tool instead.